`entrypoint.sh` is the startup script of the container in the Claude Cookbook recipe "Hosting your agent", which hosts a Python Claude Agent SDK research agent. It looks for a `serve` argument. When none is given, `run_once.py` takes over: it calls `research_agent.agent.send_query()` with the value of `$PROMPT` and exits with status 0. The command below passes no `serve` argument, so it follows that one-shot path:

```bash
docker run --rm --env-file hosting/.env \
  -e PROMPT='What is the Claude Agent SDK, in one paragraph?' \
  research-agent
```